# `GIT_OPTIONAL_LOCKS=0` and the git wrapper in `stop-hook-nudge.sh`

`GIT_OPTIONAL_LOCKS=0` and a `git()` wrapper function are the hardening in `stop-hook-nudge.sh`, the reference Stop hook for Claude Code self-hosted runners (public beta on Team and Enterprise plans):

```sh
GIT_OPTIONAL_LOCKS=0
export GIT_OPTIONAL_LOCKS
git() { command git -c core.fsmonitor= -c core.hooksPath=/dev/null "$@"; }
```

The script needs them because it runs outside Claude Code's Bash sandbox. With them, its git calls skip some git features that can start a program named in the checkout's git settings. They don't skip all such features, so operators shouldn't count on the sandbox alone.